Federation scopes decide what a pipeline can manage through Anthropic's beta Terraform provider (`anthropics/anthropic`) on the Claude API. Pipelines authenticate with Workload Identity Federation, and two scopes are relevant. A federation profile with `workspace:developer` serves Managed Agents resources such as `anthropic_beta_agent`. A federation rule with `org:admin` serves organization resources such as `anthropic_service_account`. The `org:admin` rule has two conditions: the Claude Console is the only place that can create it, and its target is a service account whose `organization_role` is `admin`.